The HubSpot Sales plugin for Claude covers seven HubSpot sales workflows. Its marketplace listing names them in this order: contact import, call prep, daily brief, follow-up drafting, call logging, contact lookup, and pipeline overview. The plugin adds skills to Claude so that a user can carry out these workflows directly from Claude, and the listing says that everything writes back to HubSpot.